Tokenization is the process of splitting text into chunks called tokens, each with a numerical ID, before a language model such as Claude processes it. It explains a well-known failure: there was a time when most large language models (LLMs) could not say how many r's are in "strawberry". The model is given one ID per chunk of text, not a sequence of individual letters to count.